**Why does web search return nothing in my limited-networking environment?**

*I thought limited networking only restricted the container itself. My Claude Managed Agents agent gets empty searches and can't fetch pages.*

The restriction reaches further than you expected. A Managed Agents environment's limited networking applies to web search and web fetch as well. With no `allowed_hosts` set, those tools return no search results and no pages.

If the agent doesn't need the web, turn both tools off. In the Anthropic Terraform provider (beta), set this argument on the `anthropic_beta_agent` resource:

```hcl
tools = [
  {
    agent_toolset_20260401 = {
      configs = [
        { web_search = { enabled = false } },
        { web_fetch = { enabled = false } },
      ]
    }
  },
]
```

Each entry in `configs` names one tool from the built-in `agent_toolset_20260401` toolset and disables it.